"Your profile is private. Making it public isn't available for your account" is a Claude profile message meaning that your plan or region may not support public profiles. You can still keep your username. A second message, "Your photo can't be used on a public profile," calls for choosing a different photo and trying again. Public profiles require a Pro, Max, or Ultra plan and aren't offered in all regions, and Claude profiles are in beta on Ultra plans.